**Q: I run a tiny shop and never built a website. Will I miss out when setting up Anthropic's Small Business plugin?**

A website isn't needed. The plugin's onboarding skill, smb-onboard, treats website research as a shortcut when a site exists and never as a requirement. If the business has no site, or the owner chooses to skip that step, the skill tells Claude to convey that nothing is lost and go straight to the interview, where it asks about the business directly. The sample wording in the skill's website-research reference is:

```
No problem — I'll just ask a few questions instead.
```